**Decision guide: list the sessions, or retrieve one?**

For Managed Agents on Amazon Bedrock, the beta List Sessions endpoint (`GET /anthropic/v1/sessions`) of the Claude API returns shortened versions of several fields. Whether a list call is sufficient depends on the question being asked.

| Question | List is enough? | Why |
|---|---|---|
| Which agent and version did this session start from? | Yes | `agent` contains `id` and `version`. |
| What is in the session's copy of the agent? | No, retrieve the session | `agent` has no other fields in a list. |
| Which memory stores are attached? | Yes | `resources` gives each one's `memory_store_id`. |
| What are a memory store resource's other fields? | No, retrieve the session | Only the type tag and two IDs are listed. |
| Does the session have resources of other kinds? | No, retrieve the session | The list shows memory stores alone. |
| How many input and output tokens so far? | Yes | `usage` has `input_tokens` and `output_tokens`. |

The two IDs on a memory store resource are different things. The `id` (`sesrsc_...`) identifies the resource, while `memory_store_id` (`memstore_...`) identifies the attached store. An empty `resources` array does not prove that a session has nothing attached, since it also appears when every resource is of another kind.

When the question starts from a store instead of a session, filter on the server. The `memory_store_id` query parameter returns the sessions whose resources include that memory store:

```
GET /anthropic/v1/sessions?memory_store_id=memstore_01Wf3kQ8tZxB2mVr7HcJ4aNd
```

Token counts in `usage` accumulate across all turns. A list response offers only those two counters, and `usage` may be null for a given session.